Claude Platform's token counting API gives an estimate of a request's tokens ahead of sending it. This helps with context window planning, since the system prompt, tool definitions and all messages count toward the window, along with the output Claude will generate. The result is an estimate made in advance; what a request actually consumed is reported afterward in the response's `usage` field.